**What gets written down when someone signs off on a control**

The lead engineer of a mobile puzzle game studio is asked by a teammate, "When I mark a security item as done in claude.ai, what is saved besides my note?"

Marking a control on the Security posture page in claude.ai creates an attestation, a record of how the organization stands on that control. The parts other than the written comment are called fields. They include:

* The control
* The value: Completed, Accepted risk, or Failed
* When the attestation was made, and any end date
* The account of the person who attested

In some cases the fields also hold a copy of the current value of an automatic or information-only control. That copy is taken at the moment the person attests, so the engineer reads it as the value at that time.